**Is one VM enough for an MCP tunnel?**

One machine is enough to get running, and more can follow. A team that wants availability copies the same configuration onto several hosts. In either layout the containers are hardened. Access comes first, because the feature is a research preview on Claude Platform and has to be requested through https://claude.com/form/mcp-tunnels. The method that starts from a single host, such as a VM, and can be replicated this way is the Docker Compose install of MCP tunnels.